The SIEM (security information and event management system) at a dental-scheduling software company shows no errors, yet a colleague's statement about a recommended security setting never appeared there. The nightly-tuned collector reads Anthropic's whole Compliance API Activity Feed and always asks for whatever is newer than its last run.

That forward-only habit is the likely cause. A Security posture activity (`org_security_control_attestation_updated`) can become queryable later than the feed's usual 1-minute indexing lag, carrying a `created_at` already in the past. Reading the full feed gives no protection, because the cursor has moved beyond that timestamp.

Add two re-reads. On every run, set `created_at.gte` to 4 hours ago. Once a day, run the same loop with a 15-day window, which also catches an activity that becomes queryable up to 14 days after its `created_at`. Consecutive runs overlap, so dropping activities whose `id` is already stored is required.